The owner of a three-person architecture studio was setting her budget in May 2024 and wanted one shared Claude subscription for herself and her two colleagues. She needed to know what each person would cost and whether a group that small could sign up.

Anthropic's Claude Team plan, announced on May 1, 2024, was priced at $30 per user per month, with a minimum of 5 seats. A seat is one user's place on the plan. The minimum mattered for her: three people fell short of it, so the smallest purchase at launch was 5 seats. At $30 each, that came to $150 per month. A studio with eight staff would have paid $240 per month at the same rate.